The organization admin at a furniture retailer keeps a hand-edited spreadsheet that guesses who is behind each Claude API credential. When traffic jumped last week, she couldn't tell whether a merchandiser's experiment or the product-description pipeline had caused it, or whether the calls were legitimate at all.

Two key types that arrived in the Claude Console on August 27, 2026 address this. A personal key acts as the user who created it, and a service account key acts as a service account, each with that account's permissions. Because every such key maps to an account, organization admins can more easily track usage for each account and ensure that key usage is legitimate.

She can ask people to create personal keys and move the pipeline to a service account key. Workspace API keys stayed supported as a legacy option, so integrations that use them can be moved gradually.